Long sessions create two temptations for self-managed Claude Fable 5.2 histories: cutting old messages to save context, and rewriting the `system` prompt or `tools` as needs change. Either edit, followed by sending thinking blocks back, fails the prefix check with a 400 error. Each has a safe substitute. Server-side compaction or context editing does the trimming, and a mid-conversation system message, where the platform supports it, delivers instruction and tool changes. The `messages` array then stays append-only, with `system` and `tools` fixed for the session.